Oluwaseun's agricultural-sensor company was founded seven years ago, but it closed a funding round last year and is now building on Claude. He assumed it was too old for Anthropic's founder program.

The eligibility rule for Claude Startups has two paths, and a company needs to meet only one. According to Anthropic's October 6, 2026 announcement, startups founded in the last five years or funded in the last two years are eligible to apply. Oluwaseun's company misses the first test and passes the second, since its round came within the last two years. A three-year-old startup with no outside funding would qualify through the founding date. Eligibility means a company may apply, and as of an October 13, 2026 update Anthropic was not accepting new applications because the cohort was full.